**Q: I've built router systems before, and I'm curious where the one in the single-agent-loop-kit support-desk example is most likely to lose information. Which tasks should I watch?**

Watch t11 and t12 in `evals/golden.jsonl`. The support-desk example in anthropics/single-agent-loop-kit starts as a router plus six subagents, each with its own prompt, tools and context, and those two tasks cross two domains. According to the example's answer key, such tasks are where a router that passes summaries between specialists is most likely to drop something. They belong to the group t01 to t12, which covers the domains, and the key lists their cross-domain nature among the things an audit should notice.